Holiday closures, unlisted price breaks, strictly enforced minimum order quantities and unreliable lead times never appear in the catalog data of the StockPilot workshop, yet they can affect which simulated supplier is the right pick. They are handled as a second pass: the score is computed first, the quirks are applied afterward, and any resulting change of supplier has to be mentioned in the rationale. Anthropic's `supplier-selection` skill lists these quirks in its table of supplier-specific overrides.